Inside `agent_identity.direct.audiences` on the old release, no authorization server's issuer URL or token endpoint should appear after a rollback of self-hosted Claude Managed Agents. The reason concerns workload authorization grants (beta), the short-lived JWTs that authorization servers exchange for OAuth access tokens. With either value in that setting, an MCP server could take an agent token and offer it to the authorization server as a grant. The rule applies to every authorization server.